**I started a test service on localhost of the self-hosted Agent Proxy's machine and sessions can't call it. Are all internal addresses blocked?**

Not all of them. Claude Code's self-hosted Agent Proxy (beta) refuses to send session requests to loopback addresses on its own machine, which explains your failure. It also refuses link-local addresses, known cloud metadata addresses, and other special-purpose ranges. Among those are `198.18.0.0/15` and the IPv6 ranges that embed an IPv4 address, namely NAT64, 6to4, and Teredo.

Private address ranges are treated differently: the proxy connects to them, so sessions can call hosts inside your network. Your Claude Tag bundles decide which hosts sessions reach beyond the Anthropic hosts allowed by default.